**Q: I'm testing Claude Desktop against a gateway on my own machine. My bootstrap response points to `https://localhost`, and it's HTTPS, so shouldn't that be accepted?**

HTTPS doesn't change the result. When a bootstrap server, the endpoint you host to return Claude Desktop configuration, sends a loopback host in any URL-valued key, the app ignores it regardless of scheme. The loopback hosts are `127.0.0.1`, `localhost`, and `[::1]`, so switching among them won't help either.

The rule covers every URL-valued key in the response, including `inferenceGatewayBaseUrl`. For a URL you want to deliver through bootstrap, use a host that isn't loopback, such as `https://llm-gateway.example.corp`.